**We call Claude through a multi-region endpoint on the Google managed offering. How do we wrap up a move to Anthropic managed without surprises?**

Start with location. Anyone using a multi-region or regional endpoint on Claude Models on Google Cloud (Google managed) should check which location Claude Models on Google Cloud (Anthropic managed) uses, rather than assume that it matches.

Then finish the migration in this order. Run a test request to confirm that your setup works. Once it passes, run your own code. If a call fails with a permission error, turn to the troubleshooting guidance for account setup. Finally, check the rate limits for the Anthropic managed offering before you move production traffic.